A property management firm's deploy script drops one old add-on and adds three new ones in a single call. The call fails, and the old add-on is still there.

Update Bundle Plugins in the Claude Tag API (beta, Claude Enterprise organizations only) is all or nothing. A Bundle is the set of instructions and access attached to Slack channels or workspaces, and an added plugin is one the Bundle doesn't already hold. Only added plugins are checked. If the API refuses any of them, it stores nothing, so the removal didn't happen either.

A plugin that fails the conditions for adding returns `400` with `plugin_not_available`. Look for the cause among the three new IDs, since kept plugins aren't checked, then resend `plugin_ids` without the offending one. Organizations with restricted changes might be unable to add any plugin at all.